**How can my GitHub Actions jobs call the Claude API using credentials that don't last long?**

Use Workload Identity Federation (WIF), which trades an identity token from your CI provider for a short-lived Anthropic access token. With GitHub Actions the flow has three stages. First, the workflow run asks GitHub's hosted issuer, `https://token.actions.githubusercontent.com`, for a signed identity token. Any workflow run is able to make that request. Second, the workflow exchanges GitHub's token for an Anthropic access token with a short lifetime. Third, your CI jobs send their Claude API requests with that access token. Keep the two tokens apart in your head: the one from GitHub identifies the run, and the one from Anthropic is what the Claude API calls use.